Sessions on a Claude Code self-hosted runner can end up with no auto mode rule lists even when `--server-auto-mode-lists` is `all`. The lists apply only if Anthropic's control plane asks the runner to apply them, and nothing you configure on the runner makes it ask. The runner's log tells you per session which case occurred: look for `the server did not ask this runner to apply the auto mode lists it sends` or `the server asked this runner to apply`. To get those lines, start the runner with `--log-level debug`. Team and Enterprise plans have self-hosted environments in public beta.

```bash
claude self-hosted-runner --server-auto-mode-lists all --log-level debug
```